**Q: If I follow plugin-dev's agent generation template, Claude hands me a finished Markdown agent file, right?**

No. In the AI-Assisted Agent Generation Template from the plugin-dev plugin for Claude Code, the reply to the generation prompt is a JSON object, and you turn it into the Markdown agent file in the following step. The object has three fields: `identifier`, which is the agent's name, `whenToUse`, which describes when the agent should be used, and `systemPrompt`, which holds the agent's instructions. The template shows this shape:

```json
{
  "identifier": "agent-name",
  "whenToUse": "Use this agent when... Typical triggers include [scenario 1], [scenario 2], and [scenario 3]. See \"When to invoke\" in the agent body for worked scenarios.",
  "systemPrompt": "You are...\n\n## When to invoke\n\n- **[Scenario A].** [Description]\n- **[Scenario B].** [Description]\n\n**Your Core Responsibilities:**..."
}
```